**Briefing: Benefits, Balance and Safeguards in Protocol Section 2.3**

*Subject.* The clinical-trial-protocol skill for Claude Code, in Anthropic's anthropics/healthcare repository, specifies the Risk/Benefit Assessment in its Step 2 "Clinical Protocol Foundation" file, `02-protocol-foundation.md`. Claude writes three parts: A. Known Potential Risks (60 lines), B. Known Potential Benefits (40 lines) and C. Assessment of Potential Risks and Benefits (40 lines).

*What may be claimed as benefit.* Realism is an explicit instruction for the short term, and the statement "No guarantee of benefit; participants may receive placebo" is permitted. Near-term benefits comprise improvement in named symptoms, with its size and timing, control or regression of disease, access to a new intervention and close study monitoring. Over the longer run, the protocol may cite durable response or lasting disease control, improved quality of life, reduced reliance on other treatments and knowledge that generalizes to future patients.

*How the balance is struck.* Part C weighs the identified risks against those potential benefits and sets them beside the risks of standard care or of no treatment. Where the trial carries higher risks, it justifies them by greater potential benefit or by the seriousness of the disease. An ethical justification statement is included.

*How risk is kept down.* Six strategies are listed: patient selection through eligibility criteria, dose selection from prior data, frequent monitoring per the SoA (Schedule of Activities), stopping rules, trained staff and oversight by a DSMB (data and safety monitoring board). Four participant protections accompany them: informed consent, voluntary participation, the right to withdraw and confidentiality.

*Status.* The skill's README describes the output as a preliminary protocol that requires professional consultation and is not medical, legal or regulatory advice.